Handing the key and bucket to a customer doesn't remove the identifier from their requests. In the beta offering of Enterprise Frontier Safeguards (EFS) to customers, requests reaching an EFS workspace carry an ID no matter which side, you or the customer, holds the key and bucket. With it, Anthropic can tell that customer's or application's Claude requests from yours and from your other customers'. The ID belongs to an API record known as a user profile.